# Self-test: true or false on Anthropic organization administration

Each statement concerns the Admin API, which manages an Anthropic organization, and the `org:admin` OAuth token that it accepts.

**1. "An `org:admin` token reaches every administrative endpoint of a Console organization."**
False. Read automatically from `ANTHROPIC_AUTH_TOKEN` and sent as `authorization: Bearer`, the token covers nearly all Admin API endpoints, including those that accept only OAuth. The Compliance API's Activity Feed is outside its reach and takes an Admin API key.

**2. "A token bound to one workspace can administer only that workspace."**
False. On Admin API endpoints, an `org:admin` token is not confined to the workspace that it is bound to.

**3. "The binding therefore never matters."**
False. If the token is bound to any workspace but the Default Workspace, `/v1/organizations/webhooks` is closed to it. Organization webhooks need an Admin API key, a token bound to the Default Workspace, or a token bound to no workspace.

**4. "The `ant` CLI can issue a token with no workspace binding."**
True, on three conditions: the login uses a new profile, `--scope "org:admin"` is the only scope, and `--base-url https://api.anthropic.com` is passed.

```bash
ant auth login --profile admin --scope "org:admin" --base-url https://api.anthropic.com
```

Here `admin` must be a profile name that is not yet in use.

**5. "Any Console organization can manage spend limits with its admin credential."**
False. An early-access preview grants this to some Console organizations only. Those in the preview can set, read, list and delete spend limits on their organization and workspaces with their admin credential, in place of the scoped key that Claude Enterprise organizations use.

**6. "End-customer profiles are one more Admin API resource."**
False. A separate API, User Profiles, deals with user profiles for end customers.